Rosa runs marketing for a chain of furniture shops, and her budget is spread over search engines, social feeds and app stores. Each morning she opens one dashboard after another, and she would like to check and adjust her advertising from the place where she already works with Claude.

OG Ads Manager, a plugin listed in the Claude marketplace, is built for this. Its listing says it lets users report on and manage nine advertising platforms from Claude: Google Ads, Meta Ads, Microsoft Advertising, TikTok Ads, LinkedIn Ads, Apple Ads, Snapchat Ads, Reddit Ads and ChatGPT Ads. Because it covers both reporting and management, Rosa can read results and also make changes. She installs it with the "Add to Claude" link on the OG Ads Manager listing. Any change to an ad account returns a preview first and applies only after she confirms.